**`push.negotiate` is true on my Claude Code self-hosted runner. I never set it. Where's it from?**

The runner's `--configure-git` flag (or its variable, `SELF_HOSTED_RUNNER_CONFIGURE_GIT=1`) writes it. On Claude Code v2.1.257 or later, `push.negotiate = true` is one of the values the runner puts into global git config at startup, next to the commit identity and the signing setup. With that setting on, git asks your git host which commits it already has before it packs a push.

If you expected the setting and it's missing, confirm two things: that the runner starts with the flag or variable, and that it runs v2.1.257 or newer. Self-hosted environments are in public beta on Team and Enterprise plans.